# Safe mode in Claude Code

Safe mode is a way of launching Claude Code with your customizations switched off, and it is the first step when testing a problem against a clean configuration.

```bash
claude --safe-mode
```

Among the things it disables are `CLAUDE.md`; skills, plugins, and hooks; MCP servers; custom commands and agents; custom output styles; custom keybindings; auto memory, workflows, custom themes, and LSP servers; and status line and file-suggestion commands. Authentication, model selection, built-in tools, and permissions keep working as they normally do.

The result is read by elimination. A problem that vanishes in safe mode comes from one of the disabled items, and the check for that item narrows it further: `/context` shows what loaded into the context window, `/mcp` shows MCP servers and their status, and `/hooks` shows active hooks.

## When an organization manages Claude Code

Managed configuration is split in two. The following parts stay on in safe mode:

- The policy in managed settings.
- Status line and file-suggestion commands that managed settings define.
- Command, HTTP, prompt, and agent hooks that managed settings define.
- Command, HTTP, prompt, and agent hooks in force-enabled plugins, in v2.1.326 or later.
- The organization's mods, in v2.1.326 or later.

The following parts are turned off:

- Managed skills, managed `CLAUDE.md` files, and managed MCP servers.
- The skills, agents, commands, and MCP servers inside force-enabled plugins.

A force-enabled plugin is therefore only partly active in a safe-mode session on v2.1.326 or later: those four kinds of hooks remain on, while its skills, agents, commands, and MCP servers are off.